Each container for a music-catalog tagging agent lives for one job, so its credential can't be baked into the image. The developer needs a way to hand it over at launch.

With a self-hosted Claude Managed Agents server, that credential is the work item's secret, which the server accepts for one session only. One way to deliver it is through standard input. The launching code pipes the secret to the container, and the container saves it to a file that only its own user can read before it starts the worker. `ANTHROPIC_WORK_SECRET_FILE` then points to the file. An entrypoint could do this, with an example path and the worker's own arguments in place of `...`:

```bash
umask 077
cat > "$HOME/work-secret"
export ANTHROPIC_WORK_SECRET_FILE="$HOME/work-secret"
exec cma-with-egress cma-with-repositories ant beta:worker run ...
```

The container doesn't receive `ANTHROPIC_ENVIRONMENT_KEY`, because that key works for every session in the environment.